Hana, a DevOps engineer at a game studio, knows that pulling a build bot out of a workspace through the Claude API needs an administrator-level token, but she doesn't know where such a token comes from.

The endpoint she wants is Delete Service Account Workspace Member, which removes a service account from a workspace and requires an OAuth access token with the `org:admin` scope. There are two ways to get that token. One is to log in with the scope:

```bash
ant auth login --scope org:admin
```

The other is a workload identity federation (WIF) rule. A token from either origin satisfies the requirement. An Admin API key is not a third option, since this endpoint does not accept those. Hana runs the login command and sends the resulting token as the bearer credential on her DELETE request.